**What "Reference: Custom Tool Loop" leaves out**

"Reference: Custom Tool Loop", sample code for Claude Managed Agents in Python and TypeScript, is compatible with sessions that have async tools enabled. It does not track which calls it has started or answered. Since several idle events can list the same call, a client based on it should add that tracking: each event ID saved before the call starts and each result saved before it is sent, in storage that outlives the client. Only tools that are safe to repeat can do without it.